**`--environment <environment-id>` (Claude Code CLI)**

`--environment` creates a new cloud session that runs on a self-hosted environment. Its argument is the ID of that environment, and environment IDs start with `ccpool_`. The flag requires Claude Code v2.1.224 or later, and it rejects some combinations with other flags.

```bash
claude -p "Fix the login bug" --environment ccpool_abc123
```

This command creates a cloud session for the task "Fix the login bug" on the environment `ccpool_abc123`.